Setting `allow_package_managers` to `true` lets a Claude Managed Agents container reach package registries such as PyPI and npm. The flag belongs to `limited` networking, the environment policy that denies outbound traffic unless it is opted in. Its default is `false`, so omitting it does not grant registry access.

```json
{
  "networking": {
    "type": "limited",
    "allow_package_managers": true
  }
}
```

The flag adds no hosts for the `web_search` and `web_fetch` tools, which follow `allowed_hosts`.